# How the Claude Compliance API Records Single Sign-On Setup

The Claude Compliance API lists a tenant's activities at `GET /v1/compliance/activities`. The tenant is the caller's parent organization or, for an organization with no parent, the organization itself. Each activity has a `type` string, and several types describe single sign-on (SSO).

Four types trace the life of an SSO connection. `org_sso_add_initiated` means that SSO setup was initiated. `org_sso_connection_activated` and `org_sso_connection_deactivated` mark a connection being activated and deactivated, and `org_sso_connection_deleted` marks its deletion.

The activated, deactivated and deleted activities each identify the affected connection with `connection_id`, an optional string that can be null. Only the activation activity also reports the kind of connection, in the optional, nullable `connection_type`, with values such as "OktaSAML" or "GenericOIDC". Deactivation and deletion records have no `connection_type` field.

Other types cover SSO configuration, and they differ in how much detail they hold. `org_sso_provisioning_mode_changed` records a change of provisioning mode and can show both sides of it: `previous_mode` holds the mode before the change and `new_mode` the mode after. Both are optional, nullable strings, and example values are "LOGIN_ONLY", "JIT_PERMISSIVE", "JIT_ADVANCED", "SCIM_PERMISSIVE" and "SCIM_ADVANCED".

By contrast, `org_sso_group_role_mappings_updated` says only that the SSO group role mappings were updated. Its fields are the common ones: `type`, `actor`, `id`, `created_at`, `organization_id` and `organization_uuid`. A reader can learn who acted and, when `created_at` is present, when it happened, but the mappings themselves are not part of the record.